Which model should the helpers run on? A developer at a concert-booking agency faces that choice twice. One helper collects venue capacities and open dates from web pages. Another reads conflicting press reviews and weighs whether a band's live show suits a seated theater.

Both are worker agents in a Claude Managed Agents (beta) multiagent roster, the list of agents that a coordinator can delegate to. For a low-cost worker, the usual pick is Claude Haiku 5.5 (`model="claude-haiku-5-5"` in the Python SDK's `client.beta.agents.create`), which fits the venue lookup: plenty of reading, little hard reasoning. Claude Sonnet 5.6 is the choice when a worker needs more judgment, as the review reader does.

Since every worker has its own `model` and is billed at that model's rates, the two helpers can differ. Each gets a narrow `system` prompt and only the tools it needs.